**Q: Building a cost dashboard. Which token counters change when a retry redeems a fallback credit token, and is the fallback model's cache warm afterward?**

Two counters in the retry response's `usage` move, in opposite directions:

| Field | Effect of the credit |
| --- | --- |
| `cache_creation_input_tokens` | Lower |
| `cache_read_input_tokens` | Higher by the same amount |

Fallback credit, a Claude Platform beta (header `fallback-credit-2026-07-01`) for retrying a refused request on another model, shifts tokens from the first field to the second, so the two add up to the same total as before. The shift is a billing change and nothing more. The fallback model's cache is still written during the retry, which means the next turn on that model can read from it.